Database schemas, server settings and translations for a ferry-ticketing platform all pass through code review, yet the Claude assistant's configuration changes whenever somebody reruns a one-off PHP script. The lead wants it reviewed like everything else.

For Claude Managed Agents, Anthropic recommends defining agents and environments as version-controlled files and syncing them with the Anthropic CLI command `ant apply`. An agent holds the model, system prompt and tools, and a session is a run started against an agent and an environment.

The work divides in two. The CLI owns the control plane, which means creating and updating definitions. The PHP application owns the data plane: it calls `$client->beta->sessions->create` with the stored agent ID. Under this split the ticketing team edits a file, reviews the change and runs `ant apply`. Creating agents from PHP code remains available for cases where provisioning must be programmatic.